**Filtering Claude API lists with `grep` and `head`**

Line-based tools such as `grep` and `head` return complete records only when every record sits on its own line. The `ant` CLI pages through Claude API list endpoints automatically, and it can emit each resulting item as a single line of JSON. A script asks for that layout with `--format jsonl`, as in this search through the beta agents resource:

```bash
ant beta:agents list --format jsonl | grep "Coding Assistant"
```